An engineer inherits a cluster that runs research agents for a market-analysis product. The colleague who installed it has moved on, and nobody recorded the install date. He needs to know how long the sandboxes' credential for the server has left.

For self-hosted Claude Managed Agents installed on Kubernetes with the Helm charts, the charts create an environment key, which the dispatcher uses when it polls the server for work. The expiry is visible by describing the Secret `cma-environment` in the namespace `cma`:

```bash
kubectl -n cma describe secret cma-environment
```

An environment key is valid for 365 days, and the chart renews it only when an upgrade runs within 60 days of expiry. With the date in hand, he can schedule the renewal inside that window. This check is for the key that the charts created.